An art gallery streams guided tours through its site, and the curator says the paintings never appear in high definition. The DevOps engineer, Ingrid, wonders whether the hosting configuration could be at fault.

It could. HD video in the Zoom Video SDK for Web requires SharedArrayBuffer, a browser feature whose presence a page can test in one line. The Zoom plugin's reference gives this check:

```javascript
const sabAvailable = typeof SharedArrayBuffer === 'function';
if (!sabAvailable) {
  console.warn('HD requires SharedArrayBuffer - enable COOP/COEP headers');
}
```

When `typeof SharedArrayBuffer === 'function'` is true, this requirement is met. When it is false, the remedy is to enable COOP/COEP headers. Ingrid can run the check on the tour page, and if the warning appears, turn those headers on for the site and test again.